**Q: We didn't train any model ourselves; we only turned on a vendor's AI-powered feature. So AI governance isn't part of our product-legal launch review, is it?**

It is. The AI governance category of the Eight-Category Launch Review Framework, in Anthropic's Product Counsel plugin (`product-legal`), asks whether a launch uses AI in any form. It covers third-party models, internally built models, AI-powered vendor features, automated scoring or classification, generative content, recommendations and predictions. It also asks whether the use case is in the AI registry, whether an AI impact assessment is done, and whether vendor AI terms have been reviewed. The auto-skip applies only when no AI component is detected. The framework notes that AI-specific rules are evolving and vary substantially by region and sector, so applicable regimes are to be researched.